"Revolutionary" and "game-changing" are the two words kept out of a sample LinkedIn launch post written for a fictional B2B SaaS company, because that company's example treats them as prohibited terms. Leaving them out illustrates terminology compliance, the check that content uses a brand's preferred terms and contains none of its prohibited ones. The sample post is one of the before/after examples in the brand-voice-enforcement skill, which belongs to the Brand Voice plugin that Tribe AI built for Claude Cowork.